**Q: What statistics come out of a Monte Carlo simulation in the `creating-financial-models` skill?**

Four kinds of results are listed for Monte Carlo simulation in `creating-financial-models`, the custom financial modeling skill in Anthropic's claude-cookbooks repository. The first is a probability distribution of valuations. The second is confidence intervals, with 90% and 95% given as examples. Third, there is a statistical summary reporting the mean, median and standard deviation. Last are the risk metrics, for which the skill names VaR (value at risk) and probability of loss.